Browser use divides the work between two parties on the Claude API: Claude decides which actions to take, and the developer's application runs the browser in which they are carried out. That arrangement makes it a client-side tool. The models that can use it are Claude Opus 4.8 and later, Sonnet 5 and later, Haiku 5.5, and the Fable and Mythos models. Managed Agents does not offer the tool.